**404 on the model ID. Quickest fix?**

Replace the value of `model` with an exact model ID copied from Anthropic's models documentation. The Claude API also accepts aliases, for example `claude-opus-5-6`. If the spelling already looks right, the model may be retired or unavailable to your organization, so ask the API what you can use:

```
GET /v1/models
```

The response shows the models open to your organization. That call matters because the 404 itself won't settle the question: a nonexistent model and one your organization cannot use both return `not_found_error`. Watch punctuation too, since `claude-sonnet-4.6` fails where `claude-sonnet-4-6` is correct.